**Locating the `tool_use` block in a Claude response**

The `tool_use` content block carries Claude's tool call in a Messages API response, but it has no guaranteed position, since text blocks might come before it. Code should therefore search the content array by `type`. With the Anthropic Python SDK, where `response` came from `client.messages.create`, the lookup and the fields to read afterward are:

```python
tool_use = next(block for block in response.content if block.type == "tool_use")
print(tool_use.name)
print(tool_use.input)
print(tool_use.id)
```